**Step 2 of skill-creator: planning reusable contents**

The skill-creator skill, part of the financial-analysis vertical plugin in Anthropic's `anthropics/financial-services` repository, calls the second step of skill creation "Planning the Reusable Skill Contents." A skill here is a package of instructions and files that extends Claude's capabilities. In this step the author takes each concrete usage example and analyzes it twice: first by considering how to execute it from scratch, then by identifying which scripts, references, and assets would help when the workflow is run repeatedly. The output is a list of reusable resources to include in the skill.